An architecture student, Lin, has Claude Desktop and Blender open side by side and wants Claude to look at her building model. She cannot find anything in Blender's menus that mentions Claude and isn't sure which program to begin with.

The starting point is Claude Desktop. What Lin needs is the Blender connector, which lets Claude read and work with an open scene through Blender's Python API. In Claude Desktop she browses connectors, searches for Blender, and adds it. The connector's page in the Directory has an Install button and notes that an add-on is required, so this step alone does not finish the job. Lin must also install the add-on inside Blender from the Blender MCP Server page, then start the connection from Blender each time she works.